**Q: Am I right that the guidance table in the earnings-analysis report template only appears when management actually gave guidance?**

Yes, the table is conditional on guidance having been provided. The one-page Guidance & Outlook part of the earnings-analysis skill's template in anthropics/financial-services covers what guidance was given (if any), how it compares with prior guidance and with Street estimates, the analyst's assessment of whether it is achievable, and key assumptions. When guidance exists, the Management Guidance vs. Estimates table shows new guidance, old guidance, change and Street for revenue and EPS, closing with a brief "Our Take":

```
                     New Guidance    Old Guidance    Change    Street
FY2024E Revenue      $XX-XXB         $XX-XXB         Raised    $XX.XB
FY2024E EPS          $X.XX-X.XX      $X.XX-X.XX      Raised    $X.XX

Our Take: [Brief assessment of guidance]
```